`vertex.WithCredentials(ctx, region, projectID, creds)` is the four-argument function in the Anthropic Go SDK's package for Claude Models on Google Cloud (Google managed). Its last parameter, `creds`, accepts credentials. The sibling function `vertex.WithGoogleAuth(ctx, region, projectID)` has the same first three parameters, a context, a region and a project ID, and no credentials argument. Both come from this import:

```go
import "github.com/anthropics/anthropic-sdk-go/v2/vertex"
```